**External Storage activity types in the Compliance API**

`org_external_storage_created`, `org_external_storage_activated`, `org_external_storage_updated`, `org_external_storage_draining` and `org_external_storage_deleted` are the five External Storage activity types in the Claude Compliance API feed at `GET /v1/compliance/activities`. External Storage is a storage bucket that an organization owns and has registered. The five types cover registration, activation, updates, the start of draining, and deletion. Every one of them has an `external_storage_id` string containing the tagged ID of the External Storage.